Developers building stablecoin apps with Claude can find a plugin in the Claude marketplace on claude.com whose listing opens with the line "Ship stablecoin apps faster." It pairs two things. One is a set of skills that the listing calls best-practice, covering smart contracts, wallets, cross-chain transfers and USDC payments. The other is Circle's MCP server, offered for real-time SDK and documentation guidance. The plugin's name is Circle Skills.